Suppose an organization tags its Claude work with a cost code, and some of that work happens in chats and sessions that belong to no project. Reporting usage and cost per tag across both the projects and that outside activity is a job for the Usage and Cost Analytics API. Eligible Claude Enterprise organizations have had this tag breakdown in beta since December 16, 2026.